**Auditing what Claude searched for**

To review web searches made in Claude Desktop on third-party (3P), look in the task or Code session telemetry that reaches your OTLP collector. Every search is logged there as a `tool_result` event: an MCP tool event when the built-in or a remote search server ran it, or a `WebSearch` event when the provider or gateway did. Seeing the query text requires capturing the tool input, and long values get truncated. That capture is enabled by adding `toolDetails` to `otlpContentCapture`.